Grades for student submissions on Padlet can be sent to a learning management system (LMS) such as Canvas or Schoology, provided the LMS is connected. The grades are synced via LTI (Learning Tools Interoperability). Both the grading and the sync can be done from a conversation with Claude by using the Padlet connector in the Claude marketplace.